**Can `claude-mythos-preview` ask for shell commands?**

Yes. `claude-mythos-preview` can request shell commands for a developer's application to run, and so can the other Mythos models `claude-mythos-5`, `claude-mythos-5-1` and `claude-mythos-5-2`. On the Fable side, the capability extends to `claude-fable-5`, `claude-fable-5-1` and `claude-fable-5-2`. All seven are supported models for the Claude API bash tool, enabled with this entry in `tools`:

```json
{"type": "bash_20250124", "name": "bash"}
```